**Seeing what is inside a skill folder on an MCP server**

To find out which files sit directly in a folder like `skill://code-review/references`, a Model Context Protocol (MCP) client can ask the server, provided the server has declared `directoryRead: true` for the Skills extension. The setting defaults to `false`, and without the declaration the call is forbidden. The answer contains a `resources` array such as this one:

```json
"resources": [
  {
    "uri": "skill://code-review/references/checklist.md",
    "name": "checklist.md",
    "mimeType": "text/markdown"
  }
]
```

The folder's URI is sent as `params.uri`, and the optional method that produces this listing is `resources/directory/read`.